`DISABLE_TELEMETRY` is one of the variables in the `env` part of Claude Code's server-managed settings that reduce Claude Code's telemetry to Anthropic. In Claude Desktop 20.24353.0 or later on 3P with the Claude API (`inferenceProvider` set to `anthropic`), new tasks and chats in the Claude tab follow some of these variables once the app has obtained the settings. With `DISABLE_TELEMETRY` set to `1`, the organization's Claude Code metrics in Claude Console leave out those tasks and chats.